**Q: Skeptic here. Has anyone trimmed Claude's output through prompting without hurting quality, and how solid is that evidence?**

There is a supporting data point, and its strength is limited. One customer running a Claude-powered app self-reported output-token cuts of about 11% with quality flat or up. That is a practitioner report, not a benchmark measurement, so it suggests the outcome is possible without promising it for your Claude API workload.

Label it that way if you cite it. To get a figure you can rely on, run your own eval with and without the output-token prompting, then compare quality, cost and median reply length. Brevity caps save money through shorter replies, which is a quality tradeoff. The test is especially worthwhile in latency-bound products, where streamed tokens are directly perceived latency.